**Design note: plugins that rely on other plugins in Claude Code**

*Situation.* A team's Claude Code marketplace, `acme-tools`, offers a `release` plugin. It needs `formatter` from the same catalog and `changelog` from a second marketplace named `shared-tools`. The team also wants `release` to start disabled.

*Declaring the need.* Each plugin entry in `marketplace.json` can carry a `dependencies` array, which lists the plugins that must be enabled for this one to work. An item takes one of three forms: a plain `"name"`, a qualified `"name@marketplace"`, or an object. The design uses the qualified form for `changelog` so that its marketplace is named.

*Crossing marketplaces.* The top-level `allowCrossMarketplaceDependenciesOn` field is an array of strings, each a marketplace name whose plugins may be installed as dependencies. It holds marketplace names rather than plugin names, and it sits beside `plugins`, not inside an entry.

*Starting state.* `defaultEnabled` is an entry boolean that defaults to `true`. It decides whether the plugin starts enabled when the user hasn't set it in the `enabledPlugins` setting. The entry's value takes precedence over the one in the plugin's own `plugin.json`, so the marketplace maintainer can choose it without editing the plugin.

```json
{
  "name": "acme-tools",
  "owner": { "name": "Acme Platform Team" },
  "allowCrossMarketplaceDependenciesOn": ["shared-tools"],
  "plugins": [
    { "name": "formatter", "source": "./plugins/formatter" },
    {
      "name": "release",
      "source": "./plugins/release",
      "defaultEnabled": false,
      "dependencies": ["formatter", "changelog@shared-tools"]
    }
  ]
}
```